The patent mode output of the infringement-triage skill, in the ip-legal plugin of Anthropic's claude-for-legal repository, has four parts: claim charts, element flags, defense flags and routing to patent counsel. For the full output structure it refers to the `fto-triage` skill, the plugin's freedom-to-operate triage. The two use the same format, with "accused product" substituted for "own product."